When a Claude Code plugin needs to ask its user for values, the author declares them as `userConfig`, and Claude Code prompts for them. Those declarations live next to the plugin's metadata in `.claude-plugin/plugin.json`, the file known as the manifest. A plugin still loads in Claude Code if that file is missing. An author who includes it must provide `name` and may leave every other field out.